**Before and after: tightening a self-hosted agent's web tools in Claude Managed Agents**

A team ran a local-events agent in a self-hosted environment and enabled both web tools with no other settings:

```json
[
  { "type": "web_search", "name": "web_search", "enabled": true },
  { "type": "web_fetch", "name": "web_fetch", "enabled": true }
]
```

They assumed that hosting the environment themselves bounded those tools. It does not. `web_search` and `web_fetch` run on Anthropic's servers in every environment type, and a self-hosted environment puts no limit on their reach. The control available to the team is a domain list on each tool's entry in the `configs` array of `agent_toolset_20260401`. The revised array:

```json
[
  {
    "type": "web_search",
    "name": "web_search",
    "enabled": true,
    "allowed_domains": ["example.com"],
    "user_location": { "type": "approximate", "timezone": "America/Los_Angeles" }
  },
  {
    "type": "web_fetch",
    "name": "web_fetch",
    "enabled": true,
    "allowed_domains": ["example.com"]
  }
]
```

Fetch behavior changes visibly. A `web_fetch` call for a URL outside the list now hands the agent an error result, seen as an `agent.tool_result` event with `is_error: true` and content naming `url_not_allowed`. Search changes without any signal, since `web_search` drops results outside its list and reports no error.

The team also added `user_location`, a setting for `web_search` only. A single optional field is enough beside `"type": "approximate"`: here an IANA `timezone`, though `city`, `region` or a 2-letter uppercase ISO 3166-1 `country` would also satisfy the rule. Anyone making this edit in the Console uses the agent form's controls for the lists and the **Raw** view for `user_location`.